"The token field is always empty," reports a developer whose grant-proposal writer produces long documents through the Claude API. Every refusal shows `null` in `fallback_credit_token`, so the discounted retry on a second model never happens. All of the app's requests turn on `resumption`.

The setting explains the empty field. Requests that turn on `resumption` use Resumable Messages, and their refusals return `null` for both `fallback_credit_token` and `fallback_has_prefill_claim`. Such a request also can't send `fallback_credit_token`.

No savings are lost. With Resumable Messages, the app retries on another model using the resumption token, which gives the same credit as fallback credit, the beta feature (`fallback-credit-2026-07-01`) that bills already-cached input at the cache-read price on the second model. The developer should remove the fallback credit code and build the retry around the resumption token.